Claude Tag charts from Slack history alone when given a prompt like this one:

```text
@Claude chart the volume of requests in this channel by week, and how long each waited for a first reply.
```

The message asks for two things: weekly request volume in the channel and the wait before each request's first reply. Claude reads the channel history to answer, so no data warehouse or other connection is needed.